# Design note: pauses, resumption and call order in `BetaToolRunner`

`BetaToolRunner` is the iterator that `client.beta.messages.tool_runner()` returns in the Anthropic Python SDK. Applications whose tools have side effects depend on when it continues, when it stops and when it executes calls.

**Base rule.** The `stop_reason` of each message decides the next step.

| `stop_reason` | Runner action |
|---|---|
| `tool_use` | Executes the requested tools and sends the results back |
| `pause_turn`, `compaction` | Sends the turn back unchanged for the server to resume |
| Anything else | Yields that final message and stops, running no tools |

**Two things alter the handling of `pause_turn`.** The beta `resumption` feature makes the runner send the paused turn's token, and when no token exists the runner disables `resumption`. Separately, a client carrying `BetaAutoResumeMiddleware` makes the runner stop at a `pause_turn` that reached the middleware's limits, so an application should expect a paused message to be the last one in that case.

**Fallback blocks.** With the `resumption-2026-10-08` beta, tool calls positioned before a `fallback` block are not run.

**Order under eager execution.** With `run_tools_eagerly=True` and `stream=True`, tools run while the reply streams. They run one at a time, in the order the model has moved on from them. A slow tool therefore delays the stream's consumer, because reading waits while a call runs.

**Eager execution combined with resumption.** A `resumption` token may continue a turn that has calls waiting. The runner then holds those calls, and no call of that reply runs before the loop body ends. At that point they run, including calls that an earlier runner already executed.